**Choosing the SSH client for a Windows fleet**

An administrator who wants every SSH host on a Windows device to go through OpenSSH needs the value `system-openssh`. One who wants all hosts on the client built into Claude Desktop needs `builtin`, and must also drop any `sshClientPath` beginning with `%LOCALAPPDATA%\`. To have OpenSSH serve only new hosts and new PCs, no value is set at all, which works this way in Claude Desktop 4.16336.0 or later. All three choices are made with one Claude Desktop key, `sshTransport`.